The `storage`, `cmek` and `human_review_exemption` features govern ongoing use of Enterprise Frontier Safeguards (EFS) for a customer who applied to Anthropic. Once all three are `active`, the platform sets up the customer's bucket and key, then adds the user profile ID to every Claude API request. Checks on the three features continue afterward, because EFS may be used for that customer only while they remain `active`. Ending EFS means moving the traffic.